An engineer named Farida is tired of receiving fresh reports of a fault that her team already logged. She asks whether incoming complaints can be compared with what is on record before they reach her.

The ticket-triage skill in Anthropic's customer-support plugin (anthropics/knowledge-work-plugins) places that comparison ahead of routing. It tells Claude to check the available sources, named with placeholders:

- `~~support platform`: search for similar open or recently resolved tickets.
- `~~knowledge base`: check for known issues or existing documentation.
- `~~project tracker`: check for an existing bug report or feature request.

The skill points to the CONNECTORS.md file for anyone who finds the placeholders unfamiliar or needs to check which tools are connected.

Only after this check does the workflow determine routing, recommending a team or queue based on the ticket's category and complexity. A match to Farida's logged bug has a place in the output's Known issue field.